A refusal is the correct outcome when a self-hosted Claude Managed Agents operator adds the scope `roles` while testing a Keycloak realm, and the refusal must be `invalid_scope`. During setup, the Keycloak administrator removes every client scope but `basic` from the deployment's client, and `roles` is one of two that sit on the list's second page. This check of a realm that accepts workload authorization grants is the operator's scope test.